**Need a curl one-liner for removing a teammate**

*I'm new to this and just want to try it from the terminal. What does the full command look like for removing a member from our organization, and where does my key go?*

Here is a complete request to the Claude API's beta Remove User endpoint:

```bash
curl https://api.anthropic.com/v1/organizations/users/$USER_ID \
    -X DELETE \
    -H 'anthropic-version: 2026-10-21' \
    -H "Authorization: Bearer $ANTHROPIC_API_KEY"
```

Set two shell variables first: `USER_ID` holds the ID of the User to remove, and `ANTHROPIC_API_KEY` holds your key. The key travels in the `Authorization` header as a Bearer token, meaning the word `Bearer` comes before it. The `-X DELETE` flag sets the HTTP method, and the `anthropic-version` header is optional on this endpoint.